To keep Claude's web searches or page fetches within chosen sites during a Messages API call, put the domain list on the tool as part of the request. The tool in question is `web_search` for searching or `web_fetch` for fetching. A list of the only permitted hosts goes in `allowed_domains`, while a list of forbidden hosts goes in `blocked_domains`. Claude Platform calls this feature web domain restrictions.